A slide-generation product written in TypeScript upgrades to TypeScript SDK 0.122.0. The build breaks on an import of `BetaSkill`, and the developer also wants to review the nightly job that deletes unused Skills.

Both matters trace to one change: `client.beta.skills` no longer sends the `skills-2025-10-02` beta header. This applies to TypeScript SDK 0.122.0, Python SDK 1.2.0, Go SDK 1.68.0, Java SDK 2.59.0, Ruby SDK 1.67.0, and C# SDK 12.44.0.

First, the beta Messages type `BetaSkill`, which is the container Skill reference, is now named `BetaContainerSkill`. Renaming the import and its uses fixes the build.

Second, `client.beta.skills.delete()` removes a Skill together with all of its versions. The nightly job should call it only when the Skill and every version of it are meant to go, since one call covers them all.